A report that stops midway through its web research, with no exception anywhere, points to the installed Claude SDK version if the agent uses the beta tool runner. The Claude API paused the turn at its server-side iteration limit, and the runner ended and presented that incomplete turn as the final message. This happens in Python before `anthropic` 1.1.0 and in TypeScript before `@anthropic-ai/sdk` 0.121.0. Projects that stay on those releases should write a manual loop to handle `pause_turn`.